**Q: I'm new to MCP. My client launched a stdio server, sent `server/discover`, and got a `DiscoverResult` back. Do I send `initialize` now?**

No. In the stdio transport of MCP specification 2026-07-28, a `DiscoverResult` shows that the server is modern: it works with metadata attached to each request, and the `initialize` handshake is a requirement of legacy versions. Read the `supportedVersions` field of the result, select a version that both your client and the server support, and continue with your requests. The `initialize` fallback is only for servers that answer the probe with an error that isn't a recognized modern one, or that don't answer within a reasonable timeout.